`external_key.failed` usually arrives within 30 minutes of someone disabling a customer-managed encryption key or removing Anthropic's access, and requests might still be succeeding at that point. `external_key.recovered` usually comes about 30 minutes after the key works again. These times for Claude Platform organization webhooks (beta) assume that each workspace using the key gets about one Messages API request a minute. Quieter workspaces wait longer for both events.